Hoping to keep the rule list short, a bookkeeper at a mining company proposes one rule that sends several tokens to a shared inventory account. The TRES Finance plugin's tres-erp-rule-suggestions skill, which guides Claude Code through building ERP accounting rules on Tres Finance, warns against it: never put multiple asset classes in a single inventory rule, because this breaks reconciliation. Each significant asset class gets its own rule.

An inventory rule in the skill's `rules.json` format therefore lists one asset class:

```json
{
  "name": "ENA Inventory",
  "conditions": {
    "asset_class": [{"name": "Ethena", "verification_status": "verified"}]
  },
  "accounts": {
    "inventory_account": "019cb750-28f8-72b7-8af0-8c9fba1d7555"
  },
  "is_ignore": false
}
```

When inventory is organized by asset class (by_asset mode), low-volume assets can fall back to the DEFAULT rule, which sets a generic inventory account.